# Decision guide: should this Claude agent use message threads?

Message threads let a Messages API client send only the new messages on each turn while the server holds the earlier conversation. They suit long agent loops, where resending everything makes the API validate and tokenize the whole conversation again. These questions settle whether a project can adopt them.

**Does the team accept a beta feature?** Threads are in beta on every model that supports them, so switching models does not change their status.

**Where does the agent run?** The feature is offered, in beta, on the Claude API, Claude Platform on AWS, Claude Models on Google Cloud (Anthropic managed), and Microsoft Foundry. An agent on one of those four platforms passes this check.

**Must these requests be zero data retention (ZDR) eligible?** If so, threads do not fit, because `/v1/messages` requests that carry `thread` are not eligible for ZDR. The effect is confined to the feature itself. Using threads does not affect an organization's use of other ZDR eligible features.

**Is HIPAA eligibility required?** Message threads are not HIPAA eligible. They are unsupported for organizations that have HIPAA readiness enabled.

**Can the client resend the conversation after a pause?** A thread is short-lived: its contents are deleted no more than 1 hour after its last use. When the API can no longer continue a thread, a continue request returns a 404 error with the code `thread_not_found`, and the client sends the full conversation in a new create request.

Where a thread is ruled out, the client sends the full conversation on each request without `thread`.